**Claude and unprepared proposal files**

Claude works with a variety of file formats and types of data. For a vendor comparison, this means the proposals can be uploaded as they were received, with no need to organize or clean up the documents first. A user adds them to the chat with the (+) button or by dragging them in, and Claude reads the unstructured material and extracts the pricing and terms for comparison.